**Streamlit mocks in the Browser Use Demo tests**

The Browser Use Demo in Anthropic's claude-quickstarts repository has a Streamlit interface, and its tests mock all Streamlit components, meaning that they replace them with stand-ins. The mocked components include `st.session_state`, `st.chat_message`, `st.markdown`, `st.write`, `st.error`, `st.code`, `st.image`, `st.chat_input` and `st.stop`. With these mocks in place, the test suite can run without a running Streamlit server.